Marta, a landscape architect, moved to a new laptop. On the old one she saved her Claude Desktop data to a zip file, and she brought that file in on the new one. Her park-redesign project appeared, but several files and one folder were gone.

She uses Claude Desktop on third-party (3P), which keeps conversations and settings on the device and can move them through an export and import. An export made by a version before 6.28899.2 can leave out some of a project's files or folders, and her old laptop ran such a version.

The repair depends on whether she merged the project into another project. If she didn't, she updates the old device, exports again, and imports the new file. If she did, a later import won't bring the files, so she copies the project's folder from the old device herself.